**Recovering a telemetry destination that the Claude API disabled**

Every automatic disable of a Claude API telemetry destination (a registered OpenTelemetry destination) can be undone, whether the reason was `sustained_failure`, `invalid_address`, or `redirect`. Disabling such a destination again does not overwrite its reason: one disabled for `redirect` still shows `redirect` after an update that sets `disabled`. The way back is an update that sets `state` to `enabled`, sent to Update a Telemetry Destination:

```
POST /v1/organizations/telemetry_destinations/{destination_id}
```